An operations lead at a logistics firm keeps her team's reports, contracts and spreadsheets in Box. She wants to know whether the AI assistant there can produce a finished file for her.

According to Anthropic's Box case study, it can. Box is a large North American software company that securely connects enterprise content to AI, so that organizations can manage files and automate business processes. Its agent, the Box Agent, gained document creation through Anthropic's Skills API on the Claude Platform. Box customers could already create, collaborate on and sign documents inside the platform. The addition lets the agent itself generate PowerPoint, Excel, Word and PDF files, using Anthropic's pre-built skills for those formats. The operations lead asks the Box Agent for the document she needs, and the agent searches Box for relevant source files and returns the generated file.